**Checking a URL before the browser navigates**

To inspect an address before your driver opens it, write a function whose parameters are a `BetaURLContext` and a URL string. The string arrives in the form Claude wrote it, and the SDK makes the call ahead of your `navigate` implementation. Hand the function to your toolset class, here a `BetaAbstractBrowserToolset20260801` subclass named `MyBrowser` that wraps your browser object `backend`:

```python
from anthropic.tools import ToolError
from anthropic.tools.browser import BetaURLContext

def url_policy(context: BetaURLContext, url: str) -> None:
    if url.lower() != "about:blank":
        raise ToolError(f"blocked: {url}")

browser = MyBrowser(backend, url_policy=url_policy)
```

This function is the URL policy of the beta browser toolset. Python names the option `url_policy`, and TypeScript passes it as `new MyBrowser(backend, { urlPolicy })`.